The unique-key rule for a Claude Managed Agents (beta) vault, one end user's collection of credentials, covers active credentials only. Among them, each MCP credential needs its own `mcp_server_url` and each environment variable credential needs its own `secret_name`. An attempt to create a duplicate returns a 409. The server URL field is `mcpServerUrl` in Java, `mcpServerURL` in PHP, `McpServerUrl` in C# and `MCPServerURL` in Go. The variable name field is `secretName` in Java and PHP and `SecretName` in C# and Go.